# Limits on dynamic workflows in self-hosted Claude Managed Agents

On a self-hosted Claude Managed Agents server, an agent can start a dynamic workflow run, and that run starts other agents. Five settings under `workflows` decide whether runs are possible and how large they can grow. Like the server's other settings, they belong in its YAML settings file, and each has a matching environment variable.

**The switch.** `workflows.enabled` (`CMA_WORKFLOWS__ENABLED`) is `true` by default and lets agents start runs. Turning it to `false` has a wider effect than blocking runs: any agent that has workflows becomes unable to start sessions.

**The total for a run.** `workflows.max_agents_per_run` (`CMA_WORKFLOWS__MAX_AGENTS_PER_RUN`) counts every agent that a run starts. Its default is `1000`, and a run that asks for more ends in an error. Values start at `1` and go up to `10000` with `store.backend: postgres`, or `2000` with `memory`.

**Simultaneous agents.** `workflows.max_live_threads_per_run` (`CMA_WORKFLOWS__MAX_LIVE_THREADS_PER_RUN`), default `64`, bounds how many agents a single run has at one moment, and the rest wait. `workflows.max_live_threads` (`CMA_WORKFLOWS__MAX_LIVE_THREADS`), default `128`, bounds the agents that all of a session's runs have at once. Both accept `1` through `2000` on `postgres` and `1` through `128` on `memory`.

**Open runs.** `workflows.max_open_runs` (`CMA_WORKFLOWS__MAX_OPEN_RUNS`) is the number of runs that one session can keep open. The default of `10` is also the ceiling, and the floor is `1`. A session at the limit is refused another run.

The limits behave differently when reached. With the defaults, a run that needs 500 agents stays under the total and works with at most 64 at a time. A run that requests 1,001 agents fails, and an eleventh open run in a session is never started.